`MessageCreateParams` describes a vision request in the Claude API C# SDK, with `Model`, `MaxTokens` and `Messages`. It is passed to `client.Messages.Create` on an `AnthropicClient`, using the namespaces `Anthropic` and `Anthropic.Models.Messages`. The user message's content list may contain several `ImageBlockParam` entries, base64 and URL sources mixed, together with a `TextBlockParam` holding the question.

```csharp
using System;
using System.Collections.Generic;
using System.IO;
using Anthropic;
using Anthropic.Models.Messages;

AnthropicClient client = new();
string imageData = Convert.ToBase64String(File.ReadAllBytes("draft.png"));

var response = await client.Messages.Create(new MessageCreateParams
{
    Model = "claude-opus-5-6",
    MaxTokens = 1024,
    Messages =
    [
        new UserMessageParam
        {
            Content = new List<ContentBlockParam>
            {
                new ImageBlockParam { Source = new Base64ImageSource { Data = imageData, MediaType = MediaType.ImagePng } },
                new ImageBlockParam { Source = new UrlImageSource { Url = "https://example.com/live.jpg" } },
                new TextBlockParam { Text = "How does the draft differ from the live page?" },
            },
        },
    ],
});
```